**When Path B falls back to C2**

Path B in the `rfq-to-quote` skill of Anthropic's Claude for Manufacturing plugin adapts a different part's existing model to a customer's drawing, and it gives way to C2, a build straight from the drawing, under listed conditions. The fallback happens if the prior model is not on file, is not found, cannot be opened by the user, or contains unsaved changes. It also happens if a required change is not controlled by one of the model's driving parameters, if the regeneration fails, or if the read-back does not match the drawing.